Is there an API for looking after the keys that an organization's code uses to call Claude? The keys in question are Developer API keys, each created with a name plus **Expires**, **Linked account** and **Scope** settings in the Claude Console. Claude Platform does support managing them through an API, and the one that handles this is the Admin API.